Priya builds an internal tool that asks Claude for small scripts, JSON snippets and regular expressions. Her test suite rates each answer on whether it sounds sensible, and the ratings look fine, yet some outputs crash when a teammate tries to use them.

What her evaluation lacks is code-based grading, a technique taught in the Claude Academy course "Claude with Google Cloud's Vertex AI". When an AI model generates code, confirming that the response makes sense is not enough. The evaluation also has to verify two mechanical properties: that the code has valid syntax, meaning it parses as the intended language, and that it follows the correct format, meaning only the requested type of code comes back with no explanation attached. Priya adds a code grader for those two checks, where small functions try to parse each output and score it 10 or 0.